`ANTHROPIC_FEDERATION_RULE_ID` carries the federation rule's `fdrl_...` ID in a Kubernetes pod that uses Claude API Workload Identity Federation (WIF). It is set together with `ANTHROPIC_IDENTITY_TOKEN_FILE` and three further variables for the organization UUID, the Anthropic service account and the workspace:

```yaml
- name: ANTHROPIC_FEDERATION_RULE_ID
  value: fdrl_...
- name: ANTHROPIC_ORGANIZATION_ID
  value: 00000000-0000-0000-0000-000000000000
- name: ANTHROPIC_SERVICE_ACCOUNT_ID
  value: svac_...
- name: ANTHROPIC_WORKSPACE_ID
  value: wrkspc_...
```

`ANTHROPIC_WORKSPACE_ID` is required when the rule covers multiple workspaces.